**Claude Mythos Preview and background compaction**

Claude Mythos Preview (`claude-mythos-preview`) supports background compaction, the beta in which a summary is requested while the conversation keeps running, on the Claude API and on no other platform. It is also the only difference between the Claude API's list and the list shared by Claude Models on Google Cloud (Google managed) and Microsoft Foundry (hosted on Anthropic). Every other model that the Claude API lists for this Messages API feature appears on those two platforms as well.